An entry in `.mcp.json` shows only that a connector has been configured and is available; it does not show that the connector responds. Treating availability as a working connection destroys trust, according to the cold-start-interview skill of ip-legal, a plugin in Anthropic's claude-for-legal GitHub repository. The skill reserves the word "connected" for connectors that are actually responding, and during setup it directs Claude to check for that state instead of relying on the configuration.